A woman who runs a small bakery chain remakes the same weekly menu graphic by hand every Monday, changing only the prices and item names. She wants to set the layout once and stop redrawing it.

Orshot addresses this kind of repetition. It is an API for automated image, PDF and video generation from templates. The work splits into two stages. First, the template is designed once, either in the Orshot studio or via Claude. After that, on-brand images, PDFs and videos are rendered from the same template with new data.

For the bakery, the menu layout becomes the template, and each week's items and prices are the new data. She can have Claude help with the design through the Orshot connector in the Claude marketplace, then ask for a fresh render whenever the menu changes.